**The Commercial Counsel practice profile file**

The cold-start interview, the first-run setup of the Commercial Counsel plugin in Anthropic's claude-for-legal repository, writes what it learns to this path:

```
~/.claude/plugins/config/claude-for-legal/commercial-legal/CLAUDE.md
```

The file is a plain-English document about the team. Every other skill in the plugin reads it before doing anything. As the README puts it, "You edit the document, not a config file."